A Claude user who wants to find something discussed in an earlier conversation can search through past conversations with chat search. A user who wants key details to carry over from one session to the next relies on memory, which lets Claude remember those details across sessions. Together the two capabilities are referred to as chat search and memory.